The error handler in an identity-threat detection app turns every `404` into "Customer not found". It now fires whenever staff try to get a customer a link to Anthropic's Verification Portal, and the message may be wrong.

The app calls `POST /v1/user_profiles/{id}/action_urls` on the Claude API to create an enrollment link, which an end customer uses to connect their user profile to their own Anthropic organization. That call returns `404` in two different cases:

- The user profile ID in the path can't be found.
- Creating enrollment links isn't enabled for the calling organization.

The status code is the same for both. The ID is the thing to check first: it should match an existing profile, with a form such as `uprof_011CZkZCu8hGbp5mYRQgUmz9`. If the ID is right, the other cause remains, and the handler's wording should mention both.